**Env vars for OTLP export from the Claude Agent SDK?**

*Want traces, metrics and logs. Exact names please.*

Set these at the container or orchestrator level, swapping in your own collector's address for the endpoint:

```bash
CLAUDE_CODE_ENABLE_TELEMETRY=1
CLAUDE_CODE_ENHANCED_TELEMETRY_BETA=1
OTEL_TRACES_EXPORTER=otlp
OTEL_METRICS_EXPORTER=otlp
OTEL_LOGS_EXPORTER=otlp
OTEL_EXPORTER_OTLP_PROTOCOL=http/protobuf
OTEL_EXPORTER_OTLP_ENDPOINT=http://collector.example.com:4318
```

This configuration turns on OTLP (OpenTelemetry Protocol) export for all three signals from your `query()` calls. The beta flag, `CLAUDE_CODE_ENHANCED_TELEMETRY_BETA`, is required only for traces. Keep it for the setup you described, and omit it if you later export just metrics and logs. Note that prompt text and tool inputs are not part of the exported data by default.